When later thinking blocks in a Claude API conversation become invalid after the client has been pruning reasoning, two causes are worth checking. A gap in the sequence invalidates all thinking blocks that follow the gap, which is the effect of removal from the middle of the history. A block that was omitted for some turns and then returned invalidates whatever thinking was generated during its absence, which is the effect of restoring a removed block. Preserved thinking tolerates neither.